# Comparison: the two "Important" lists in the Rust SDK's REVIEW.md

The review instructions for the Anthropic SDK for Rust, REVIEW.md in the anthropic-sdk-rust repository, contain two lists of findings to report as "Important". One is written by a generator. The other sits under "This repository's own rules" and applies to hand-written code. The table sets some of their entries side by side by theme.

| Theme | Generated list | Repository's own list |
|---|---|---|
| Failing on incoming data | Code that fails on an enum member, union variant or field this version does not know | `unwrap`, `expect`, indexing or `panic!` on what the API, the network, a file or the environment gives |
| Redoing existing work | A client-side copy of validation that the API does | A helper that a `match`, a standard trait or a generated method already covers; outside JSON read with `serde_json::from_*` into a `Value` or a caller's type where `crate::wire` has the reader |
| Altering or losing data | Code that validates, reorders, defaults or drops part of a request the caller built | A `From` that can fail or drops data unsaid |
| Comments and docs | A comment that restates the code, or runs past three lines on a symbol that is not public | A doc block marked `ignore` |

Some entries have no close partner. The generated list reports a hand-written list of fields, variants or names that generated code also carries, when a missed member would cause a bug and no tripwire test (one that catches the omission) exists. The repository's own list adds a new `macro_rules!` in `src`, code outside a feature that names what the feature brings, and an error type with a variant that the function cannot return.